**My reading is that the leak cases for a research preview MCP tunnel are an either/or list, so I stop at the first match. Correct?**

No. For a Claude Enterprise research preview tunnel whose page says "Use connect tokens for this tunnel" or shows a **Beta token**, you follow each case that applies:

- **Beta token:** an Owner rotates it, which disconnects the tunnel clients that use it, and contacts your Anthropic account team.
- **Tunnels API key, cluster, host or Owner's account:** an Owner revokes each active Tunnels API key, and the compromise steps, the exposed-key steps or both follow, in that order.
- **Anything else:** follow the compromise procedure if it applies, otherwise the standard leaked-token steps.

A Beta token and a connect token exposed together trigger the first and third cases.